`https://api.anthropic.com/v1/deployments` is the endpoint that creates a Claude Managed Agents scheduled deployment (beta) over raw HTTP. The request sends a JSON body with `name`, `agent`, `environment_id`, `async_tools`, `initial_events` and `schedule`. It carries four headers: the API key, the API version, the beta header and the content type.

```bash
curl -fsSL https://api.anthropic.com/v1/deployments \
  -H "x-api-key: $ANTHROPIC_API_KEY" \
  -H "anthropic-version: 2026-10-21" \
  -H "anthropic-beta: managed-agents-2026-04-01" \
  -H "content-type: application/json" \
  -d @- <<EOF
{
  "name": "Weekly compliance scan",
  "agent": "$AGENT_ID",
  "environment_id": "$ENVIRONMENT_ID",
  "async_tools": {"type": "enabled"},
  "initial_events": [
    {"type": "user.message", "content": [{"type": "text", "text": "Run the weekly compliance scan."}]}
  ],
  "schedule": {
    "type": "cron",
    "expression": "0 20 * * 5",
    "timezone": "America/New_York"
  }
}
EOF
```